Beta status ended on September 24, 2026, for one group of sessions served by the Claude Compliance API's local session endpoints: those from Claude for Microsoft 365, running in Word, Excel, Outlook, or PowerPoint. A session belongs to that group when its `product_surface` value starts with the prefix `office_agents`, so code should match on the beginning of the value.